`--deseq2_design` is the option that the bio-research plugin's nf-core/atacseq 2.1.2 reference (anthropics/knowledge-work-plugins) gives for differential accessibility analysis. It takes a design file, a CSV with the columns `sample` and `condition` that assigns each sample name to a condition:

```csv
sample,condition
CONTROL,control
TREATMENT,treatment
```

The file is passed as `--deseq2_design design.csv`. According to the reference, the `deseq2/` folder appears in the results if this option is provided.